**Decision guide: stopping an action in Claude Code before it happens**

Several Claude Code hook events fire ahead of an action and let the hook handler block it. Choose among these four by asking what needs to be stopped.

| What should be stopped | Event | When it fires |
| :- | :- | :- |
| A tool call | `PreToolUse` | Before the call executes |
| A command the user typed turning into a prompt | `UserPromptExpansion` | As the command expands, before the prompt reaches Claude |
| A shell command injected by a skill | `PreSkillShellCommand` | Before that command runs, while the skill is loading |
| A change of model | `PreModelSwitch` | Before Claude Code applies a switch that you or a client requested |

Two of these have counterparts that fire afterward, and those suit reacting to an outcome.

For tool calls, `PostToolUse` follows a call that succeeded and `PostToolUseFailure` follows a call that failed. A team that wants to refuse `rm -rf` needs `PreToolUse`, since the later two events arrive after the call has run.

For models, `PostModelSwitch` fires once the session's model has changed. Its coverage is wider than that of `PreModelSwitch`: it also fires for changes Claude Code makes on its own, such as restoring the model when you resume a session. Use `PreModelSwitch` to veto a requested switch, and use `PostModelSwitch` to keep track of which model the session ended up on, whoever caused the change.